Claude Docs is available on the Free, Pro, Max, Ultra, Team, and Enterprise plans. Every plan except Enterprise has it switched on by default. For Enterprise plans, the default changes to on as of October 15, 2026. An Enterprise owner who wants the organization to have Claude Docs earlier can enable it in Organization settings > Artifacts, at https://claude.ai/admin-settings/artifacts.